Meeting and webinar create/update operations on the Zoom API carry a special per-user limit of 100 per day, according to the rate-limits reference in the Zoom Plugin, a partner-built Claude plugin in Anthropic's knowledge-work-plugins repository. The limit applies to all Meeting/Webinar IDs hosted by a specific user, so it is not counted separately for each meeting. It resets at 00:00 UTC.